# Questions About Deleting Claude Code Sessions

**Can I remove one cloud session without waiting for a retention period to end?**
Yes. Individual Claude Code cloud sessions can be deleted at any time. The action is permanent for that session's event data.

**I ran sessions on my laptop with my claude.ai account. Can Anthropic's copies be deleted?**
You can request it from claude.ai. Search **Settings** for **Delete sessions stored by Anthropic**, then select **Delete**.

**Does that request affect Remote Control sessions?**
It can. Selecting **Delete** may also take your Remote Control sessions off claude.ai/code. Any that are still visible there, or that sit in your archived sessions, are deleted individually in the same manner as cloud sessions.

**What does Claude Code keep on my own disk?**
Plaintext session transcripts under `~/.claude/projects/`, which let you resume a session. They stay for 30 days unless you change `cleanupPeriodDays`. A session started or most recently continued in Claude Desktop or Cowork is outside that limit by default.

**Which agreement has the full details for my account?**
People on Free, Pro, Max, and Ultra plans should read the Consumer Terms at anthropic.com/legal/consumer-terms. Team, Enterprise, and API users should read the Commercial Terms of Service at anthropic.com/legal/commercial-terms. Both groups should also read the Privacy Policy at anthropic.com/legal/privacy. The Privacy Center at privacy.anthropic.com has more on retention practices.